**`enableFileCheckpointing` in the TypeScript Claude Agent SDK**

`enableFileCheckpointing` is an option for `query()` from `@anthropic-ai/claude-agent-sdk`. Setting it to `true` tracks the agent's Write, Edit and NotebookEdit changes so that files can be rewound.

```typescript
import { query } from "@anthropic-ai/claude-agent-sdk";

const opts = {
  enableFileCheckpointing: true,
  permissionMode: "acceptEdits" as const,
  extraArgs: { "replay-user-messages": null }
};

const response = query({
  prompt: "Add doc comments to utils.ts",
  options: opts
});
```

`permissionMode` lets edits go through without a prompt, while `extraArgs` makes restore-point UUIDs appear in the stream. Bash changes are reverted only in files the main conversation had already edited with a tool such as Write or Edit.